How Claude participates in a Slack channel is governed by a setting that resists the usual reset. An attempt to send `null` for its stored value, so that it would be inherited again, gets a `400` response from the Claude Tag API. Because the API stores no settings from a request in which one is rejected, other changes sent alongside aren't saved either. This setting is the reply mode. The Claude Tag API is a beta offered only to Claude Enterprise organizations.